**Could our gateway be eating events during Claude's thinking phase?**

*Our app calls Claude through LiteLLM in OpenAI format. Difficult questions end in timeouts, and hiding the reasoning from users made no difference.*

Yes, it can. The Claude API streams empty events while Claude thinks so that the stream stays open, and LiteLLM's OpenAI-format routes, `/chat/completions` among them, drop those events. Long thinking can then run past a timeout, and that holds even for apps that never show summaries.

A single one of these changes is enough:

1. Increase the timeout in your client.
2. Call LiteLLM's `/v1/messages` route.
3. If you run a LiteLLM proxy, open its configuration file and set `sse_keepalive_ping_interval_seconds` to `15` under `litellm_settings`.